# Case study: one host, two Claude Tag Bundles, opposite rules

A company attaches one Claude Tag Bundle to its workspace and a second Bundle to a design channel in that workspace. An administrator wants Claude to stop sending requests to `uploads.example.com`. Through the Claude Tag API (beta, Claude Enterprise organizations only), she adds a block domain entry to the workspace's Bundle with the Python SDK:

```python
import anthropic

client = anthropic.Anthropic()

domain = client.beta.organization.claude_tag.bundles.domains.create(
    "capp_011CZkZjLP1cWxj5EtMmdgbq",
    match={"hosts": ["uploads.example.com"]},
    action={"type": "block"},
)
print(domain.id)
```

A block entry refuses requests to a host that Claude could otherwise reach. The same call with `action={"type": "allow"}` would create an allow entry.

The design channel's Bundle already holds an allow entry for that host. When a request from the channel matches both entries, the order of precedence puts the channel's Bundles ahead of the workspace's, so the request goes through. Had both entries sat at the same level, the block entry would have won. The ranking applies whenever several entries or credentials match one request.

To keep the host blocked everywhere, the administrator has to check every Bundle. Listing the design channel's entries reveals the allow entry even if a teammate added it in claude.ai, because the API's list includes those entries. If it turns out to be a read-only entry, the API can't update or delete it.

Two limits remain after the conflict is resolved. Domain entries don't cover some requests, such as pages opened with Claude's fetch tool. A compromise that blocks only part of the host is less dependable and can break some tools.